Quitting at the first idle event can strand a Claude Managed Agents session that still expects something from the client. A TypeScript loop that serves custom tools (tools that the client executes) avoids this by looking at the stop reason before it exits. If the reason says the session is waiting on the client, the loop keeps reading the stream, and any other reason ends the labeled loop. The waiting reason is `requires_action`, found at `stop_reason.type` on the `session.status_idle` event in the beta SDK:

```typescript
case "session.status_idle":
  if (event.stop_reason.type !== "requires_action") {
    break loop; // the label on the enclosing for await
  }
  break;
```